**A Normal CRUD App Compared with Datadog's Temper**

Temper is Datadog's runtime in which agents write specifications that a deterministic kernel verifies and runs. Sesh Nalla, Datadog's VP of engineering, has explained why the company did not simply build a CRUD (create, read, update, delete) app in its place. Capability was not the reason: he says Claude Code can produce a CRUD app in TypeScript or Python very well. The difference, in his account, lies in how each approach treats the state machine, meaning the states of a system and the transitions between them.

| | Normal CRUD app | Temper |
|---|---|---|
| Control logic | Spread across routes, database constraints, service code, background jobs and documentation | Held as data in a transition table |
| State machine | Implicit in the codebase, even with good tests and coverage | Explicit |

Nalla describes two further properties of Temper. The first concerns what the agent writes and who compiles it: "The agent produces a precise description, not arbitrary code. The compilation step is outside the LLM, the same way you hand Rust code to the Rust compiler." The second concerns change. Since the transition table is "data, not spaghetti control flow buried in service methods," agents can alter it dynamically, with safety, and hot-reload it without passing through CI.

The Datadog team turns this contrast into advice for other teams. It asks whether a codebase's control logic is explicit or scattered, and it recommends extracting the state machine from routes, service methods and background jobs. The result should be a transition table that an agent can read, modify and hot-reload under policy.